The bootstrap response is the configuration Claude Desktop fetches from a Claude apps gateway, and the app requests it when it starts. After you redeploy the gateway with a changed policy, a closed Claude Desktop therefore picks up the change at its next start. An open Claude Desktop checks for a changed response every 10 minutes by default, but it applies only a few settings without a restart; most wait until the app starts again.